**Two flavors of DPA in dpa-review**

The `dpa-review` skill in Anthropic's privacy-legal plugin states that Data Processing Agreements (DPAs) "come in two flavors and the review is nearly opposite for each." When a customer sends its DPA, the organization is defending its operational flexibility. When the organization sends a DPA to a vendor, it is protecting its own data and its customers' data. The two reviews draw on the same playbook, stored in the plugin's CLAUDE.md configuration file, but they read it from opposite rows.